**Q: My understanding is that each refresh of the Claude Code diff pane makes about two passes over the whole tree. Correct?**

Yes, in a repository with commits that is the usual count. Each fetch by the diff mod, the plugin behind `/diff`, normally reads the whole tree twice. The first read is one `git diff --numstat`, and its rows also supply the totals. The second is one `git ls-files`, which finds untracked files.

The hunks, meaning the blocks of changed lines under each file, usually cost one more `git diff`. That command is limited to the paths of the files shown, so it is not a third read of the whole tree.